Luis leads back-end work at a startup whose Zoom App keeps user sessions, and he needs a key to sign or encrypt them. He assumes that Zoom hands one out along with the other credentials. The partner-built Zoom plugin in Anthropic's knowledge-work-plugins repository points him elsewhere. Its Zoom Apps SDK environment variables reference lists `SESSION_SECRET` for session signing and encryption, with the status "Recommended" and not required. Where several other keys have a Zoom Marketplace path, this one has the instruction "Generate and manage in your own secret manager". The developer therefore creates the value and looks after it. Luis generates a secret in the secret manager his team already uses and supplies it to the app under the name `SESSION_SECRET`. It is distinct from `ZOOM_APP_CLIENT_SECRET`, which comes from App Credentials in Zoom Marketplace and is used for the OAuth token exchange.